**The `model` attribute on Claude Code metrics**

The `model` attribute lets you split Claude Code's OpenTelemetry data by the model involved. It is available on three metrics: `claude_code.token.usage`, `claude_code.cost.usage`, and `claude_code.lines_of_code.count`. Separately from `model`, every Claude Code metric can be segmented by the standard attributes, the common set of attributes that Claude Code attaches to its telemetry.